At a textile mill, the production-planning agents are due for a new token-signing key. The engineer in charge has told the owner of the MCP gateway and considers the notifications done. A colleague points out that the mill's setup also involves two authorization servers.

The colleague is right. The mill runs self-hosted Claude Managed Agents with workload authorization grants, and that widens the set of receivers, the parties that must have the new agent identity public keys. Each authorization server counts as a receiver, and so does the client registration for each `client_id` setting. This holds for a planned key change and for a leak.

The engineer sends every key set that the mill publishes to the administrator of each authorization server. Because this change is planned, the servers wait to sign with the new key until all of these receivers have it.